**Q: The code review part of Anthropic's Claude Code, Level 2 workshop only covers the pull requests I open myself, correct?**

No, the setup is meant to reach further than your own work. In the step called "Review every pull request," you write a REVIEW.md file and set up automated code review in GitHub, so that every pull request gets reviewed, not just yours. Anthropic lists the REVIEW.md and automated code review on every pull request among the things attendees leave with. The workshop's preparation list also asks for a GitHub account that can add a GitHub Action to a repo.